A student-advising startup compares course catalogs across colleges, and its developer's first draft piles delegation settings, spending limit and environment into one big dictionary. She needs to know which call receives which setting.

The multiagent pattern in Claude Managed Agents (beta) splits them between two Python SDK calls. `multiagent`, `model`, `system` and `tools` are set on the agent. `environment_id`, `async_tools` and `budget` are passed with `agent=agent.id` when the session is created:

```python
agent = client.beta.agents.create(
    name="Catalog comparer",
    model="claude-opus-5-6",
    system="Delegate each college to a copy of yourself. Start a workflow run for dozens of catalogs.",
    tools=[{"type": "agent_toolset_20260401",
            "default_config": {"permission_policy": {"type": "auto"}},
            "configs": [{"name": n, "enabled": True} for n in ("web_fetch", "web_search")]}],
    multiagent={"type": "multiagent_20261001",
                "subagents": {"type": "enabled", "predefined_agents": [{"type": "self"}]},
                "workflows": {"type": "enabled"}},
)

session = client.beta.sessions.create(
    agent=agent.id, environment_id=env.id, async_tools={"type": "enabled"},
    budget={"type": "limit", "max_list_cost": {"amount": "2500", "currency": "USD"}},
)
```

`env` is an environment created beforehand. The budget `amount` is in cents, making this cap $25.00.